Fatima's agent reported that it had saved the proposal to `/mnt/session/outputs/proposal.md`, and now her Python job needs that text so it can show the account manager. All she has in hand is the session.

In Claude Managed Agents (beta), a file that an agent wrote with the `write` tool can be recovered from the session event log. The call is recorded as an `agent.tool_use` event whose `input` holds both `file_path` and `content`. With the Anthropic Python SDK, she lists the events and matches on the tool name and path:

```python
BETAS = ["managed-agents-2026-04-01"]

proposal = ""
for ev in client.beta.sessions.events.list(session.id, limit=1000, betas=BETAS):
    if (
        ev.type == "agent.tool_use"
        and ev.name == "write"
        and ev.input["file_path"].endswith("proposal.md")
    ):
        proposal = ev.input["content"]
        break
```

The loop stops at the first matching `write` event, and `proposal` stays an empty string if no event matches.